**When I replay a stored transcript, how can I tell which tool call a subagent's message came from?**

Look at `parent_tool_use_id` on the `SessionMessage` objects that `getSessionMessages()` returns in the TypeScript Agent SDK. For a message produced by a subagent, this field holds the `tool_use_id` of the tool call that started that subagent. The starting call can be either an `Agent` tool call or a `Skill` tool call.

The type is `string | null`. Messages from the main session have `null` here, and so do messages from older sessions. Keep that second case in mind: in an older session, a `null` value doesn't by itself show that a message came from the main conversation.